Every final response in an event-seating planner goes through the same two steps: save Claude's blocks to the conversation history, then run the tool calls that book the tables. The developer wants to know whether any last response should skip both.

One rare case should. The planner uses Resumable Messages, the Claude API beta (header `resumption-2026-10-08`) in which one assistant turn spans several requests. Normally, when the turn ends with a value such as `end_turn`, the application adds the response's `content` to the `assistant` message that holds the turn's earlier blocks.

With `schema_enforcement_failed`, the application discards the response instead. Its `content` stays out of the `assistant` message, and its tool calls must not be run, so no table is booked from it. Because the case is rare, ordinary testing may never show it, so the planner needs a deliberate branch for it.